AWS MCP is listed as best for AWS infrastructure management in the claude-automation-recommender skill, which belongs to the Claude Code Setup plugin. MCP is the Model Context Protocol, through which servers connect Claude to external tools and services. The skill recommends AWS MCP when a project shows any of four signs: `@aws-sdk/*` packages in its dependencies, infrastructure as code written with Terraform, CDK or SAM, Lambda development with serverless functions, or use of the cloud data services S3 or DynamoDB.